Memory stores in the Claude Managed Agents beta, which hold text documents across sessions, work with models from five families:

- Fable: `claude-fable-5-2`, `claude-fable-5-1`, `claude-fable-5`
- Mythos: `claude-mythos-5-2`, `claude-mythos-5-1`, `claude-mythos-5`, `claude-mythos-preview`
- Opus: `claude-opus-5-6`, `claude-opus-5-5`, `claude-opus-5`, `claude-opus-4-8`, `claude-opus-4-7`, `claude-opus-4-6`, `claude-opus-4-5-20251101`
- Sonnet: `claude-sonnet-5-6`, `claude-sonnet-5-5`, `claude-sonnet-5`, `claude-sonnet-4-6`
- Haiku: `claude-haiku-5-5`, `claude-haiku-4-5-20251001`

Two of the 20 IDs end in a date, `claude-opus-4-5-20251101` and `claude-haiku-4-5-20251001`.